A bar that keeps moving is a common reason an agent's go-live gets delayed, Anthropic's forward deployed engineers report. Their remedy has a sequence: get the sign-off teams' written agreement ahead of the build, revise the quality targets once experiments on real data have been run, and fix them in place before production testing begins. Meeting the bar permits launch without capping further improvement afterward. This is how their playbook recommends handling an agent's acceptance criteria.